CMEK setup on Claude Platform on AWS, where CMEK stands for customer-managed encryption keys, follows four stages in a set sequence. First, you create an AWS KMS key in AWS and give it your key policy. Second, you copy that key's ARN. Third, you add the ARN in the Claude Console as an encryption key. Fourth, you attach the key to a workspace. The work therefore begins in AWS and finishes in Claude, and the final stage, attachment, can't be undone.